**A reviewer flagged "voodoo constants" in my Agent Skill script. What's the complaint?**

The term, associated with Ousterhout's law, refers to configuration values that nobody has justified. In scripts bundled with an Agent Skill, each parameter should be documented with its reasoning. If you as the author don't know the right value, Claude can't be expected to work it out either.

Unexplained magic numbers look like this in Python:

```python
TIMEOUT = 47  # Why 47?
RETRIES = 5  # Why 5?
```

Self-documenting values carry their rationale:

```python
# HTTP requests typically complete within 30 seconds
# Longer timeout accounts for slow connections
REQUEST_TIMEOUT = 30

# Three retries balances reliability versus speed
# Most intermittent failures resolve by the second retry
MAX_RETRIES = 3
```

To address the review, add a comment to each setting that says why you chose it, as `REQUEST_TIMEOUT` and `MAX_RETRIES` do here.